# Decision Guide: Overtime Edge Cases in payroll-prep

The payroll-prep skill in Anthropic's Small Business plugin gives Claude a handling rule for six awkward overtime situations. Most of them turn on whether the business owner has stated a policy.

**Did the pay rate change in the middle of the week?** The overtime premium is based on the weighted average rate for that week, unless the owner specifies something else.

**Did the person earn two rates in one week, such as shop and field?** Use the weighted average here as well, and say which rates went into it.

**Is the business in a state with daily overtime?** The owner's rule wins. With no rule stated, apply weekly overtime and say so explicitly.

**Does a shift cross midnight?** Its hours belong to the day on which it started, unless the owner's policy differs.

**Was paid time off (PTO) taken in an overtime week?** PTO usually does not count toward overtime hours. Because this is an assumption, it has to be stated.

**Did the work fall on a holiday?** A holiday premium applies only if the owner has a stated policy. It is never assumed.

One instruction covers all of these branches: whenever Claude assumes a rule that the owner did not state, it must name the rule it applied. The skill's own example is the line "applied weekly overtime, no daily rule on file". An owner who reads that can correct it in five seconds, the rules say, whereas an owner shown nothing but a total has no way to do so.

The plugin's README adds that the plugin does not provide financial, tax, legal or HR advice, and that its outputs should be reviewed by the owner and, where appropriate, a qualified professional.